Omar copied a friend's chime theme onto his laptop, started a session in the Claude Desktop app's Code tab, and searched the title bar for the little speaker icon his friend had described. It wasn't there.

That speaker button turns on theme sound, which a Claude Code mod (a plugin with code) supplies by passing `sound` to `$.theme.set`. Two early checks are the version and whether the mod loaded at all.

For the version, Omar runs `/status` in the Code tab. Anything before v2.1.329 doesn't accept `sound`, and the call fails with an error like this one:

```text
theme.set does not know the attribute "sound"
```

The fix is to update the Desktop app and then start a new local session. If the version is recent enough, he confirms that the mod loaded. A mod whose directory is saved under `~/.claude/skills/` loads when a session starts.